In the discernment-nudge skill from Anthropic's anthropics/skills repository, a nudge is a set of 2-3 follow-up questions that Claude appends to an answer. Three of the listed cases for it concern work Claude does for the user. One is multi-step reasoning or analysis where an early assumption, if wrong, would change the conclusion. Another is interpreting data or research on the user's behalf. The third is drafting a substantive artifact (goals, a plan, a pitch, a proposal, an email) whose content rests on choices or assumptions about the user's situation. An artifact is excluded when the user supplied the substance and Claude only reshaped or reformatted it.